Discernment, one of the four Ds of the AI Fluency Framework, is the competency of critical evaluation. That evaluation is carried out at all three levels: product, process and performance. These match the three aspects of communication covered by Description, another of the Ds. Claude Academy teaches Discernment as part of the 4D Framework in its AI Fluency for Students course.